`client.messages.count_tokens` in the Anthropic Python SDK counts the input tokens of a message list. It takes a `model` and the `messages` to measure, and the result exposes the count as `input_tokens`. This helper function wraps the call for Claude Sonnet 5.5, whose model ID is `claude-sonnet-5-5`, and returns just the number:

```python
import anthropic

client = anthropic.Anthropic()

def count_tokens(messages):
    result = client.messages.count_tokens(model="claude-sonnet-5-5", messages=messages)
    return result.input_tokens
```